**Allowing Amazon Bedrock and the Mantle endpoint in Claude Code**

To keep Claude Code (v2.1.285 or later) on Amazon Bedrock only, an administrator writes `{"allowedProviders": ["bedrock"]}` in `managed-settings.json`. That one entry is not enough when the Mantle endpoint is enabled alongside Bedrock. Certain endpoints additionally call for an endpoint variable inside a managed `env` block. The Mantle endpoint gets its own entry in the list, `"mantle"`:

```json
{
  "allowedProviders": ["bedrock", "mantle"]
}
```